**Postmortem: a round that was reported before it finished**

*Background.* A team was tuning a Claude-powered support bot with the claude-api skill's `/claude-api hillclimb` loop, which repeats a cycle of changing the app, rerunning a fixed eval and comparing scores. Each round gets a row in a status table, and an HTML report is regenerated alongside that table every round so that people can drill into the results visually.

*What happened.* During round 3, an engineer ran the report builder on `.claude/hillclimb/support-bot/` while the eval runner was still appending rows to `v3/results.jsonl`. The build succeeded, and the v3 row showed a clear lead. That score covered only the 31 cases that had landed out of 50. After the runner exited, the lead was gone.

*Why nobody noticed.* The full viewer, `shared/evals/report/build-report.mjs`, was not on disk, so the flow used the fallback, `shared/evals/report/build-report-lite.mjs`. The full viewer marks an incomplete variant with an `N/M cases` badge. The lite report has no badge: a smaller case count is the only clue, and nobody compared counts.

*Why the build went ahead at all.* The builder needs no dedicated inputs. It reads the `summary.json`, `results.jsonl`, `traces/` and `change.*` files that rounds already produce, so a variant still in progress is scored on however many cases are present.

*Actions.*

1. Start the build only after the round's runner has exited.
2. With the lite report, compare the new variant's case count against the size of the eval before sharing anything.
3. Publish no partial report from either builder, badged or not.
4. Rebuild round 3 now that all 50 cases are in. This also rewrites `trajectory/scores.tsv`, which both builders produce.